**Worked example: one tool call, from request to final text (Claude API, Python SDK)**

The Claude Cookbook's Pydantic tool use recipe (April 12, 2024), whose code sets `MODEL_NAME = "claude-opus-5-5"`, tested a chatbot with a client-side `save_note` tool on this request:

```
Can you save a private note with the following details?
Note: Remember to buy milk and eggs.
Author: John Doe (johndoe@gmail.com)
Priority: 4
```

**Spotting the call.** The first `client.messages.create` response, `message`, came back with the stop reason `tool_use`, which signals that Claude wants a tool run. The code then locates the block that holds the call. With any other stop reason, `message` itself serves as the final response.

```python
if message.stop_reason == "tool_use":
    tool_use = next(block for block in message.content if block.type == "tool_use")
```

**Reading the input.** The block's `name` was `save_note`. Its `input` held the note text, the author's name and email, `priority` 4 and `is_public` False. The user never mentioned `is_public`; Claude inferred the value from the words "private note".

**Returning the result.** The application ran the tool and got `save_note_response`, a Pydantic object that printed as `success=True message='Note saved successfully!'`. A second request carried it back as a string, tied to the call by the block's `id`, with the `tools` list of tool definitions passed again:

```python
response = client.messages.create(
    model=MODEL_NAME,
    max_tokens=4096,
    messages=[
        {"role": "user", "content": user_message},
        {"role": "assistant", "content": message.content},
        {"role": "user", "content": [
            {"type": "tool_result", "tool_use_id": tool_use.id,
             "content": str(save_note_response)}
        ]},
    ],
    tools=tools,
)
```

**Extracting the reply.** This expression yields the text of the first block that has any, or None when no block does:

```python
final_response = next(
    (block.text for block in response.content if hasattr(block, "text")),
    None,
)
```

The reply confirmed the saved note and listed its visibility as Private.